**Design note: what a Claude API latency report contains**

A report from `/claude-api latency-optimize`, the claude-api skill's workflow for reducing time per completed task, is built around three quantities that always appear together: seconds, quality and cost. Showing the wait alone would hide whatever was traded to shorten it.

**Paid results sit beside unpaid ones.** Some improvements depend on spending more. In that case the report also shows what the changes that add no cost achieve by themselves, so the reader can see how much of the gain the extra money buys. A layout might look like this:

| Option | Seconds | Quality | Cost |
|---|---|---|---|
| Current setup | measured | eval result | baseline |
| Changes that add no cost | measured | eval result | no increase |
| Those changes plus a paid one | measured | eval result | higher |

**The unpaid row still needs a quality entry.** "Adds no cost" describes the bill. Such a change could still alter the answers, and it isn't treated as safe until the project's eval, its test of answer quality, confirms that quality held.

**Prices and other changeable facts are fetched fresh.** Availability, parameters, headers, limits and prices are taken from documentation pages retrieved in the same session. Remembered values aren't used, and a fetched page overrides the latency guide when the two conflict.

**Empty findings are reported as they are.** A row whose difference falls within the noise says "can't tell", and a report may conclude "no changes recommended".